**Questions and Answers on the Gemini MCP Plugin**

*How does a person use Gemini MCP in Claude?*
By asking in ordinary language. The plugin's marketplace listing says that a natural-language question gets a grounded answer drawn straight from the APIs of the Gemini digital-asset exchange. It names three chores that this avoids: copy-pasting, custom scripts and manual data wrangling.

*How many tools does the plugin have?*
It lists 19, and each one carries the `gemini_` prefix.

*What ground do those tools cover?*
They fall into five areas: authentication status, market data, prediction markets, networks and assets, and account data. Examples from four of the areas are `gemini_auth_status`, `gemini_list_prices`, `gemini_list_prediction_events` and `gemini_list_balances`.

*Which tools deal with networks?*
There are two. One is `gemini_get_network` and the other is `gemini_get_assets_for_network`. They are the only tools among the 19 with "network" in their names.

*Is the plugin about the market or about the user's portfolio?*
Both, according to the listing, which says that AI assistants can reason over the market and the user's portfolio through it.

*Who is in control?*
The listing's answer is the user. It describes Gemini MCP as a safe, transparent bridge that keeps the user firmly in control while the assistant works with the data, and it calls the plugin read-only.